**The trace ID and span ID pair**

Together, a trace ID and a span ID let you count a Claude OpenTelemetry span exactly once. This is needed because a span, one step in a trace such as a model request, can arrive more than once. A retried delivery is one cause. Check whether your observability platform removes duplicates itself. Where it doesn't, use the pair of IDs to collapse repeats before summing values such as `gen_ai.usage.input_tokens`.